A call can leave from your own server and still be treated by the Claude API as browser traffic. This happens when the back end passes along a request that began in a browser exactly as it arrived. The fix is for the back end to create its own fresh request to the API. The cause is a header that the browser put on the original and that survives forwarding: `Origin`.